**Recommended metadata in plugin.json**

`plugin.json`, the manifest of a Claude Code plugin, requires only `name`, but Anthropic's `plugin-structure` skill recommends seven more fields: `version`, `description`, `author`, `homepage`, `repository`, `license` and `keywords`. The `author` value is an object with `name`, `email` and `url`. The `version` follows semantic versioning (MAJOR.MINOR.PATCH), and `keywords` are used for plugin discovery and categorization.

```json
{
  "name": "plugin-name",
  "version": "1.0.0",
  "description": "Brief explanation of plugin purpose",
  "author": {
    "name": "Author Name",
    "email": "author@example.com",
    "url": "https://example.com"
  },
  "homepage": "https://docs.example.com",
  "repository": "https://github.com/user/plugin-name",
  "license": "MIT",
  "keywords": ["testing", "automation", "ci-cd"]
}
```